A data engineer working in Claude Code has an MCP tool that returns rows of sensor readings as text. He would like people to get a chart in their Claude conversation, but he has never built a user interface for one.

What he wants is an MCP App, interactive UI that an MCP server renders inside a Claude conversation, and the MCP Apps skills plugin guides Claude Code through building it. He installs the plugin in Claude Code with two commands, in this order:

```text
/plugin marketplace add modelcontextprotocol/ext-apps
/plugin install mcp-apps@mcp-apps
```

Once the plugin is installed, he asks the agent in plain words. "Add a UI to my MCP tool" matches his case, since the tool already exists. "Create an MCP App" is the other suggested request.